Specification Enhancement Proposals, abbreviated SEPs, are the main route for proposing major changes to the Model Context Protocol (MCP). Every SEP has two parts: a concise technical specification of the proposed feature and a rationale for it. Proposals carry numbers and titles, such as SEP-2575 "Make MCP Stateless" or SEP-1686 "Tasks", and the MCP documentation keeps an index of all of them along with a guide to submitting a new one.